Decagon, a customer support software platform, uses Claude to power support for both B2B (business-to-business) and B2C (business-to-consumer) companies in multiple industries. Anthropic's Decagon case study marks out this range with two examples: Eventbrite represents the consumer platforms, and Rippling represents business software. Decagon serves both kinds of company with AI agents built on Claude.